A help desk lead at a publishing house remembers a recurring ticket from early 2026: "You said Claude could see our project tracker, but it can't." The admin had switched the link on, yet it did nothing for people who had not signed in to it themselves.

That was how MCP connectors worked before June 18, 2026. A connector, which gives Claude context from a work tool through the Model Context Protocol, needed action at two steps. First an admin enabled it for the organization, and then every individual user authorized it personally.

Anthropic's enterprise-managed authorization, announced on that date, streamlines the second step. The admin authorizes the connector once through the company's identity provider, and users inherit access from there instead of each completing their own authorization.